**Q: The Chat SDK × Managed Agents quickstart turns a fenced JSON block into a clickable card. Couldn't a malicious web page trick the research agent into faking one?**

Imitation is possible, and the quickstart plans for it. Agent-authored text flows through the same renderer as the real ```` ```card ```` fence, so a prompt-injected page (one whose text carries instructions aimed at the agent) could lead to an imitation of the fence. For that reason the web page in `managed-agents/chat-sdk` of anthropics/claude-quickstarts validates the fence strictly before the JSON becomes a link: the stats must be numeric and the session ID must have the right shape. According to the quickstart's `skill.md`, the worst case after validation is a cosmetic box linking to the Anthropic Console. It recommends keeping this check if you copy the pattern.